**No place to pick an encryption key on a workspace**

*New to Claude Platform here. A teammate told me to set the encryption key on one of our workspaces, but I've looked all over that workspace's settings and there's no such option. Where did it go?*

Check how the workspace handles data retention. The **Encryption key** setting, which is where a customer-managed encryption key (CMEK) is assigned, exists only on a workspace that retains data. A workspace that doesn't retain data has no such setting at all, which explains why you can't find it. Select **Standard data retention** for that workspace first, since that is the prerequisite for having the **Encryption key** setting.